**`BetaManagedAgentsPrecondition`**

`BetaManagedAgentsPrecondition` is an object in the beta Memories API for Claude Managed Agents memory stores. It is an optional condition that must hold for an update to a memory to apply. If the request leaves it out, the update is unconditional. Currently the only supported variant is `content_sha256`, which checks the hash of the memory's current content.